**Coding benchmarks leak into training data all the time. Did Anthropic do anything about that for the SWE-bench Pro numbers in its Claude cost comparisons?**

It ran a check for recall. SWE-bench Pro is Scale AI's 2025 benchmark, "SWE-Bench Pro: Can AI Agents Solve Long-Horizon Software Engineering Tasks?", and because it is public, models can reproduce parts of its tasks from training. A model acting as judge found strong signs of recall on some problems. Anthropic then recounted cost and score comparisons on the subset without those problems. The measurements use a 482-problem subset selected for compatibility with Anthropic's evaluation harness, so the scores are not comparable to the public leaderboard. Confirm any model or effort choice on your own coding tasks.